**What's the openssl command for a dedicated MCP tunnel CA?**

For a Claude Enterprise MCP tunnel where you supply the certificate authority (CA) and key, run this with OpenSSL 3 in a new, empty directory:

```bash
(umask 077; openssl req -x509 -newkey ec -pkeyopt ec_paramgen_curve:secp384r1 \
  -pkeyopt ec_param_enc:named_curve -nodes -sha384 -days 1825 -keyout ca.key -out ca.crt \
  -config <(printf '%s\n' '[req]' prompt=no distinguished_name=dn x509_extensions=ca \
    '[dn]' 'CN=MCP Tunnel CA' '[ca]' basicConstraints=critical,CA:TRUE,pathlen:0 \
    keyUsage=critical,keyCertSign,cRLSign subjectKeyIdentifier=hash))
```

It runs under `umask 077` and writes `ca.key` and `ca.crt`. The key is EC on `secp384r1`, the digest is SHA-384, and validity is 1825 days. The inline config names the CA `MCP Tunnel CA` and sets `basicConstraints=critical,CA:TRUE,pathlen:0`, `keyUsage=critical,keyCertSign,cRLSign` and `subjectKeyIdentifier=hash`. Use this CA for that tunnel alone.